**Controlling how hard a Managed Agents agent works per call**

The amount of work Claude puts into each inference call can be set when an agent is created in Claude Managed Agents (beta) through `POST /v1/agents`. The level may be written directly as a string, for example `"high"`, or wrapped in an object, for example `{"type": "high"}`. To set it, `model` is passed as a config object with an `id` instead of a plain model string, and the level goes in that object's `effort` field.

```json
{
  "name": "Bug investigator",
  "model": {"id": "claude-opus-5-6", "effort": {"type": "high"}}
}
```